**Q: I keep getting lost in the enum types for MCP elicitation. How do they all relate?**

Think of two levels. For forms that a server requests with `elicitation/create` to collect user input, MCP specification 2026-07-28 defines `EnumSchema` as a union of three types: `SingleSelectEnumSchema`, `MultiSelectEnumSchema` and `LegacyTitledEnumSchema`.

The first two split again. A `SingleSelectEnumSchema` is either `UntitledSingleSelectEnumSchema` or `TitledSingleSelectEnumSchema`. A `MultiSelectEnumSchema` is either `UntitledMultiSelectEnumSchema` or `TitledMultiSelectEnumSchema`. The titled variants carry a display title for each option.

That makes five concrete types. Avoid `LegacyTitledEnumSchema`, which is due to be removed in a future version in favor of `TitledSingleSelectEnumSchema`.